SEP-2575, created on 2025-06-18, locates the core problem of stateful Model Context Protocol (MCP) in one requirement: a server must retain session state from previous requests in order to understand subsequent ones. The proposal says this stands in direct opposition to how modern, cloud-native systems are designed, since those systems favor stateless services for their resilience and scalability.